**Extra settings on the two web tool entries**

`web_search` and `web_fetch` have `configs` entries in the Claude Managed Agents (beta) toolset that go beyond `enabled` and `permission_policy`. They also accept domain lists, which control the sites the web tools can reach, a cap on fetched content, and a search location, which localizes search results. One platform exception applies: on Amazon Bedrock, the web fetch and web search tools are not available.